**Q: The run's finished and I'm curious what each subagent actually told the coordinator, word for word. Is that still retrievable in Claude Managed Agents?**

Yes, from the session's event list (Managed Agents beta). Subagents report through `send_to_parent`, and each raw payload, along with any guidance from the coordinator's advisor model, is held in an `agent.thread_message_received` event. Join the text blocks of its `content` to read it in Python:

```python
BETAS = ["managed-agents-2026-04-01"]

def text_of(content):
    return "".join(b.text for b in content if b.type == "text")

for ev in client.beta.sessions.events.list(session.id, limit=1000, betas=BETAS):
    if ev.type == "agent.thread_message_received":
        body = text_of(ev.content) or "[redacted]"
        print(ev.from_agent_name, body)
```

Advisor content can be withheld, so the joined text may be empty. The `or "[redacted]"` fallback handles that case. Advisor messages carry `from_agent_name == "anthropic.advisor"`.